Running a permitted custom tool call, returning its output to the session, and reconnecting are tasks that a Go developer on Claude Managed Agents does not have to code by hand. The Go SDK bundles all three into the session tool runner, which `client.Beta.Sessions.Events.NewToolRunner` constructs from a context, a session ID and options. Two limits apply: the helper neither confirms paused calls nor shows agent messages, and older SDK versions of it can execute a call that was denied, so stay on the latest release.

```go
runner := client.Beta.Sessions.Events.NewToolRunner(runCtx, session.ID, anthropic.SessionToolRunnerOptions{
    Tools: []anthropic.BetaTool{runTests},
})
```